**Q: After restarting, I see `cma-server listening` on one of our three self-hosted Claude Managed Agents servers. Does that prove workload authorization grants are configured?**

One line on one server isn't enough. The restart is the last operator step for workload authorization grants (beta), and each server must log three things afterward:

- your `mcp.allowed_hostnames` list
- `workload authorization grants are signed`
- `cma-server listening`

Look at the logs of all three servers and find all three items on each. If the logged host list differs from your settings file, check whether the `CMA_MCP__ALLOWED_HOSTNAMES` environment variable is set, because it overrides the file even when it is empty.